A data analyst is flattening a role's permissions into a spreadsheet and needs to know which ID columns each kind of permission fills. The permissions come from the `anthropic_beta_rbac_role_permissions` data source in the Anthropic Terraform provider (public beta), where `items.resource` describes what each permission applies to and the identifier fields vary by kind.

A `connector` resource has `connector_id`, the ID of the connector. A `connector_scope` resource has `connector_id` and `scope`, the OAuth scope the permission names. A `connector_tool` resource has `connector_id` and `tool_name`, the tool's published name. An `organization` resource has `organization_id`, the organization's UUID. An `all_connectors` resource has no fields. All of these identifier fields are read-only Strings. Four columns, `connector_id`, `scope`, `tool_name` and `organization_id`, cover every case, and rows for `all_connectors` leave all four blank.